**We use Claude Platform on AWS. My script to rename a workspace points at api.anthropic.com like every tutorial I've seen. Is that the right host for us?**

Claude Platform on AWS has its own host, and the AWS Region is part of the hostname. The Update Workspace request is a POST to:

```
https://aws-external-anthropic.$AWS_REGION.api.aws/v1/organizations/workspaces/$WORKSPACE_ID
```

Here `$AWS_REGION` stands for the Region and `$WORKSPACE_ID` for the Workspace being updated. The path, `/v1/organizations/workspaces/{workspace_id}`, is identical to the one used at `api.anthropic.com`, so within the URL only the host changes. Swapping the host isn't the whole job, though: the AWS example also signs the request with AWS SigV4 instead of sending an `Authorization: Bearer` header, and it adds an `anthropic-workspace-id` header.